**Q: Can my Claude Code mod intercept a call to the mods API, like a file read or a model call?**

In most cases, yes. A mod is a Claude Code plugin whose JavaScript or TypeScript hooks module registers hooks on events, and most mods API methods are also events. The event name is the namespace plus the method, for example `fs.read`, `model.complete`, or `ui.open`.

Check whether the event appears in the `OpEventOf` type in the type declarations for your build. If it does, your hook has three possible returns:

```js
return next(e)          // pass the event on
return { deny: reason } // refuse the call
return { value }        // answer the call yourself
```

Search the declarations that Claude Code writes into your mod's directory, because the GitHub copy can describe a newer or older version than the one you run.